`server_retry` in `CLAUDE_RUNNER_SPAWN_REASON` means that Anthropic gave up on the previous spawn request, or on starting the session on its runner, and is retrying. The `spawn-runner` hook of the Claude Code self-hosted environment did not fail. One such request needs nothing from you. If the value keeps appearing, whether on one session or across many, report it to your Anthropic account team. The orchestrator supplies the variable from Claude Code v2.1.318, and self-hosted environments are in public beta on Team and Enterprise plans.